**When my Rust code handles tool calls from a Claude Managed Agents event stream, what type is the tool input? Do I need another dependency?**

The input arrives as a `serde_json::Value`, so you do need that crate in the project:

```sh
cargo add serde_json
```

Two functions that you write for the streaming loop receive this value along with the tool's name. One is `approve`, which decides whether a paused tool call may go ahead by asking a person or applying your rule. It should deny when nobody is watching and must never allow every call. The other is `run_custom_tool`, which executes your custom tools. This applies to the beta Managed Agents methods in the Anthropic Rust SDK.